**I added our Claude Code marketplace pinned to a release branch. If I run an update, will it jump to the repo's default branch?**

No, the pin is respected. A `ref` is the branch or tag you attach when adding a marketplace, as in the `owner/repo#ref` or `owner/repo@ref` source forms. When you later run `claude plugin marketplace update`, Claude Code moves a marketplace added with a branch or tag `ref` to the newest commit on that same ref. The repository's default branch isn't used for it, so a marketplace added on your release branch keeps following that branch:

```bash
claude plugin marketplace update your-marketplace
```